**Functions in qc_plotting.py**

`qc_plotting.py` is the visualization module of the single-cell-rna-qc skill in Anthropic's Bio-Research plugin (anthropics/knowledge-work-plugins). It offers three functions that take an AnnData object `adata`:

```python
plot_qc_distributions(adata, output_path, title)
plot_filtering_thresholds(adata, outlier_masks, thresholds, output_path)
plot_qc_after_filtering(adata, output_path)
```

In that order, they generate comprehensive quality control plots, visualize the filtering thresholds, and generate post-filtering plots.